**`events/subscribe`**

`events/subscribe` is the method behind webhook delivery in the Model Context Protocol (MCP) Events extension, defined in SEP-3415 (created 2026-10-05) for protocol revision `2026-07-28` and later. The client calls it to register a callback URL that uses `https`. The server then POSTs signed events to that URL. Delivery runs under a TTL (time to live), and refreshing that TTL is the client's job. Webhook is available only for event types that advertise it.